**Q: Am I right that Aqua's discover step can work out a tech stack by research if I don't bring my own preferences?**

Yes. In the Aqua plugin from the Claude plugin marketplace, `aqua-discover` settles a project's technology direction in one of two ways: it takes the user's stack preferences, or it researches options. The technology question comes second, though. As stage 1 of AQUA (AI-powered Quality & Unified Application Engineering), `aqua-discover` has the job of defining the project, and it begins by capturing three things: the goal, the problem being solved and the users. After recording those, it turns to the choice of technology.